A runbook at a commercial laundry service records how to confirm who signed the software that connects claude.ai to its route-scheduling MCP server. Its author wants the exact signer values, and a place to look if they ever go stale.

For Claude Enterprise MCP tunnel releases, cosign 3 or later takes two identity flags. One gives a pattern for the signing workflow, and the other names the OIDC issuer:

```bash
set -- \
  --certificate-identity-regexp '^https://github\.com/anthropics/(mcp-gateway|tunnel)/\.github/workflows/publish\.yml@refs/heads/main$' \
  --certificate-oidc-issuer https://token.actions.githubusercontent.com
```

The pattern matches the `publish.yml` workflow on `main` in either `anthropics/mcp-gateway` or `anthropics/tunnel`. After `set --`, both flags reach `cosign verify` and `cosign verify-attestation` as `"$@"`.

The signing identity can change. If it does, the MCP tunnel releases page gives the new value for `--certificate-identity-regexp`, so the runbook should point readers there alongside its saved copy.